Some admins want the audit trail from Claude's Microsoft 365 add-ins to arrive at a collector that they run themselves. Claude for M365, which brings Claude into Excel, PowerPoint, Word, and Outlook, allows this routing. The way to set it up is to configure a custom OpenTelemetry collector, which then serves as the destination for the audit trail.